`client_tool_results` is a read-only attribute under `tools.agent_toolset_20260401.configs.web_fetch.url_sources` in the `anthropic_beta_bedrock_agent` data source of the Anthropic Terraform provider. For a Managed Agents agent on Amazon Bedrock, it states which custom tools' results contribute URLs that the web_fetch tool may fetch. The attribute is null when not set, and that null value allows the results of every custom tool.